**Architecture decision record: retain the asynchronous summarizer**

*Status:* accepted, pending the measurement below.

*Context.* Our tutoring product calls Claude Haiku 5.5. To avoid pauses, a worker summarizes long sessions while the student keeps chatting, and the summary replaces the old turns once it is ready. Claude Haiku 5.5 has preserved thinking, under which a `thinking` block is valid only when the history before it is unchanged. This background compaction therefore invalidates the thinking in every turn produced above the swap point. No append-only client-side version of the scheme exists without the `compact-2026-09-04` beta (on-demand compaction).

*Decision.* We keep the summarizer for now. A rewrite is not automatically required, and we want the cost before paying for one.

*Measurement.* We run our eval against today's harness with `drop_block`, the setting that discards invalid blocks, placed in the eval runner's configuration and never in production code. Each response's `input_transformations` is recorded and joined to the conversation's score and token usage. The same run serves as the baseline if we later evaluate the beta's append-only form.

*Handling the retained turns.* There are two ways to live with the scheme. We can remove thinking from those turns ourselves, as a deterministic and recorded strip, or we can send `drop_block`. The reasoning lost is identical. We chose the strip because it is explicit, although `drop_block` needs just one field.

*Risk considered.* The field that takes `drop_block` or `error` enforces the check on every request carrying it. Added to production while our other history edits remain unfixed, it would cause all currently broken conversations to start losing reasoning or failing immediately. It waits until those fixes have landed.